No sales conversation is needed for an eligible organization to turn on HIPAA readiness for the Claude API if Anthropic's standard terms suit it; the Anthropic sales team is the contact when a negotiated BAA (business associate agreement) is required. Otherwise, an organization admin handles it in the Claude Console by reviewing and executing the standard BAA. The place for that is `platform.claude.com/data-controls/privacy`, the Data privacy page.